**Looking for connector settings in Slack**

Someone searching Slack for a place to add a connector for Claude, or to sign in to one, won't find it, because Slack doesn't have settings for Claude's connectors. Both the setup and the authentication happen on claude.ai instead. So when Claude says in Slack that it has no access to a service you use, claude.ai is where Claude Tag's connectors get configured.